**Q: When I create a Claude API user profile for a customer, is its ID derived from what I submit? I figured it would encode the details I enter.**

It encodes none of them. When you create a user profile for an end customer (a customer who uses Claude through your product or platform), Anthropic gives the profile an opaque ID. That ID holds none of the details you provide.

Anthropic assigns the ID, and your job is to send it with every request you make for that end customer. This is how Anthropic tells the customer's traffic apart from your own usage and from the traffic of your other end customers.